**My agent exits and the test results never reach Claude**

*New to this. I answer `run_tests` with `status: "running"`, Claude says the tests are underway, and my program quits. Four minutes later the results have nowhere to go.*

Your loop is probably stopping at `stop_reason: "end_turn"`. With async tools on the Claude Messages API, Claude can end its turn while a call is still running, and a loop that quits there never sends that call's result.

Continue until no async call is running. After `end_turn`, check for unfinished calls; if any exist, wait for a result and send it in a new `user` message. The API doesn't report which calls are running, so your application must keep that list itself. Set your own time limit on the wait as well.